Get Tunnel Certificate and Archive Tunnel Certificate are endpoints of the Claude platform's Tunnels API that work on a single certificate. Their paths carry two placeholders: `{tunnel_id}` for the tunnel and `{certificate_id}` for the certificate. The first retrieves the certificate with GET, and the second archives it with POST.

```
GET  /v1/tunnels/{tunnel_id}/certificates/{certificate_id}
POST /v1/tunnels/{tunnel_id}/certificates/{certificate_id}/archive
```

Both are in research preview, require `anthropic-beta: mcp-tunnels-2026-06-22`, and may change without a deprecation period.